Two safety steps surround a slow call made with async tools on the Claude Messages API. Before the work starts, a risky tool compares its approval and its input values with records that your application keeps. After the work ends, whatever a build or test run printed is treated as untrusted. Label it with its origin and neutralize its angle brackets, whether it appears in a successful result or is quoted in an error. The replacements in Python are `&lt;` for `<` and `&gt;` for `>`:

```python
safe = output.replace("<", "&lt;").replace(">", "&gt;")
content = f"Output of the tests of {package}:\n{safe}"
```